**Uploaded files land under `/mnt/session/uploads/`, so I figured my cloned GitHub repo would be there too in Claude Managed Agents. It isn't. Where did it go?**

Look in `/workspace/<repo-name>`. That is where a `github_repository` session resource is cloned when you don't specify a location; `/mnt/session/uploads/` is the root for `file` resources. A repository at `https://github.com/owner/repo` ends up at `/workspace/repo` by default.

To choose another location, set the optional `mount_path` field, which is the path where the repository will be cloned. As a TypeScript `resources` entry:

```ts
{
  type: 'github_repository',
  url: 'https://github.com/owner/repo',
  authorization_token: process.env.GITHUB_TOKEN,
  mount_path: '/workspace/app',
}
```

The agent's working directory defaults to `/workspace`, the parent of the default clone path.